At month end, Luis in the finance office of a Zoom distributor must collect every bill, file a printable copy of each, and dig into one invoice that looks off. The Billing tag of the Zoom Commerce API, listed in the partner-built Zoom plugin in the GitHub repository anthropics/knowledge-work-plugins, has three operations, all of them GET requests under `https://api.zoom.us/v2`:

```
GET /commerce/billing_documents
GET /commerce/billing_documents/{documentNumber}/document
GET /commerce/invoices/{invoiceNumber}
```

`getAllBillingDocs`, the first, gets all billing documents for a distributor or a reseller. `downloadBillingDoc`, the second, gets the PDF document for the billing document ID. `getInvoiceDetail`, the third, gets detailed information about a specific invoice for a distributor or a reseller. Luis would use the first for his list, the second for the copies and the third for the invoice in question.